**Procedure: totaling `usage` by `workflow_run_id`**

`workflow_run_id` is the filter for computing one workflow run's token usage in Claude Managed Agents (beta).

1. List the session's threads.
2. Pass each response's `next_page` as `page`, stopping when `next_page` is `null` or missing.
3. Keep the threads that carry the run's `workflow_run_id`.
4. Skip any thread with no `usage`.
5. Add up the token counts in `usage`.

Finished runs work too, since archived threads, with status `terminated`, stay in the list.